`ant apply --yes agents environments` is the one-time provisioning step of the copilot-kit-ag-ui quickstart, and it needs version 2.0 or later of the `ant` CLI. It runs between installing and starting the app:

```sh
npm install
ant apply --yes agents environments
npm run dev
```

The `--yes` flag is used where there is no terminal for the confirmation prompt. `npm run dev` starts the server on :8787 and the web app on :5173. After an edit to `agents/financial-assistant.md`, a bare `ant apply --yes` publishes the new agent version, and the server must be restarted to pin it.